**`managed-settings.json` with a required sandbox and simulator tools on**

This `managed-settings.json` keeps the sandbox required and turns Claude's iOS Simulator tools back on in Claude Code Desktop on macOS, where Claude Desktop v5.1231.0 or later would otherwise turn them off:

```json
{
  "sandbox": {
    "enabled": true,
    "allowUnsandboxedCommands": false
  },
  "allowMobileSimulatorToolsOutsideSandbox": true
}
```

The build scripts and apps that Claude runs with these tools execute on the Mac outside the sandbox. On each Mac, the user quits and reopens Claude Desktop so it reloads managed settings. To confirm, a developer opens the simulator pane (public beta) and asks Claude to build and run their app.